Earlier Streamable HTTP revisions of the Model Context Protocol (MCP), versions `2025-03-26` through `2025-11-25`, had four mechanisms that are not part of revision 2026-07-28:

- Servers could assign a session through the `Mcp-Session-Id` header, terminated with HTTP DELETE.
- Clients could open a standalone Server-Sent Events (SSE) stream with HTTP GET to receive server-initiated messages.
- Servers could send JSON-RPC requests on SSE streams.
- Streams were resumable through `Last-Event-ID`.